**Q: We run several Anthropic organizations and have a general-purpose Cloud Storage bucket lying around. Can it serve as storage for Enterprise Frontier Safeguards on Claude Models on Google Cloud (Anthropic managed)?**

Make a new one instead. Customer-owned storage for Enterprise Frontier Safeguards (EFS, in beta) on Google Cloud Storage calls for a new bucket used by a single organization alone. Reuse is allowed in one situation: if this same organization already has a bucket, it can keep using it. Finish creating and testing the bucket before you turn on EFS for any workspace. A cloud admin handles creation by running a setup file from the Claude Console, which makes the bucket and a key and grants Anthropic access. An Organization Admin then connects the bucket in the Claude Console.